**Connectors Directory: plan availability**

The Connectors Directory is available on every Claude plan, the Free plan included. Connectors are what give Claude access to a person's tools and data in services such as Google Drive, GitHub, and Slack. Beyond the directory, an account on the Free plan can also add a custom connector, with a limit of one. Plans can be compared at claude.com/pricing.